**Q: We're tidying up old workspaces in our Claude organization and I was about to archive a few. Could that affect customers we've linked through Linked billing? I'm not even sure which workspace their requests use.**

It could, so look up your app's default workspace before archiving anything. In Linked billing, part of the Claude Platform OAuth beta, requests made with a customer's OAuth access token run in the workspace that you set as your app's default. Archiving that workspace revokes every token in it, so the customer tokens you rely on there would stop working. Keep the default workspace off your cleanup list while those tokens are in use.